For a device heading down the 510(k) pathway, Claude should identify 3-5 predicates; for De Novo or PMA (premarket approval), it needs precedents from those pathways. Research on a device also has to settle whether it is Class I, II or III, find its product code, name its pathway (510(k), De Novo, PMA or Exempt), note Special Controls when it is Class II, and establish clinical data requirements. The IDE (Investigational Device Exemption) risk status, significant (SR) or nonsignificant (NSR), must come with reasoning. This is the device checklist in the research step of Anthropic's clinical-trial-protocol skill, from its healthcare plugin.